Picture a Claude Managed Agents session capped at $25.00 that paused after consuming $25.03 at list rates. A new cap of $25.02 is higher than the old one yet still fails with a 400, `budget.max_list_cost must be greater than the session's consumed list cost`. Caps may move up or down, but they must strictly exceed what has been consumed. The right starting point for the new number is the session's reported `usage.list_cost`, which reflects the overshoot that the previous `max_list_cost` does not.